The founder of an online candle shop suspects that some of his ads take money every day and bring in no orders. He wants them found and dealt with, but he insists on having the last word before anything in his accounts is changed.

The Windsor.ai for Social Ads plugin for Claude includes a command that works on those terms:

```
/wasted-spend
```

It finds ad spend that is not converting across all connected ad platforms, and it fixes the problem only after the user approves. Windsor.ai's listing puts it as "fix it after you approve". The order matters for the founder: the search comes first, his approval comes second and the fix comes last. This differs from the plugin's `/optimization-review` command, which is read-only, proposes changes and never applies anything.